Claude Code was initially blocked from deployment at Stripe by security concerns, according to Anthropic's customer case study. Stripe needed a CLI-native coding assistant, one built for the command-line interface, that also met enterprise security requirements. Those requirements meant engineers couldn't simply install whatever they wanted: supply chain attacks are a real concern, and random JavaScript packages on corporate laptops posed a risk that Stripe found unacceptable.